The first new object has just landed in a warehouse robotics company's Amazon S3 bucket, and the on-call developer reaches for the switch that sends live operator questions to Claude.

It's too soon. Attaching a bucket for customer-owned storage in the Enterprise Frontier Safeguards (EFS) beta doesn't take effect right away. Until it does, Sealed Safety Data, the data that the bucket is meant to keep, might go to Anthropic-managed storage if the workspace had no safety data bucket before. A single arriving object doesn't end the waiting period either, because Anthropic's servers don't all pick up the change at once.

The rule is to send only test requests with no sensitive data until 10 minutes after the first new object arrives. The developer notes the object's arrival time, keeps dummy questions flowing, and moves live traffic over after those 10 minutes.